**`ChangeNotApplicable` and `NotOffered`**

`ChangeNotApplicable`, from `merchant_agent/changes.py` in anthropics/commerce-agents, is what merchant backend methods raise when the system behind them is not wired yet. In this design an unwired system is a backend method that fails, and its tool stays registered so that the prompt bytes do not change. `NotOffered`, in `shopping_agent/backend.py`, is a narrower signal: the system itself is on, but the store does not serve one particular item or seller.